**What to gather before connecting a private identity provider to Claude Enterprise**

Before Claude can reach a private OAuth authorization server, find that server's metadata; the usual locations are `/.well-known/openid-configuration` and `/.well-known/oauth-authorization-server`. Line up a person who can add the MCP server's connector, which takes an Owner or Primary Owner. Confirm as well that your Helm or Docker Compose tunnel is already running, already routes to the MCP server, and has a configuration you are able to change. With these in place, you can begin setting up OAuth sign-in through an MCP tunnel in Claude Enterprise.